**Finding the controls for model and effort**

A teammate told Jonah, an intern at an investment firm, to "turn up the effort" before rerunning a company memo in Claude. He has been hunting for the control for ten minutes without luck.

The control is in Claude's model menu, which is next to the send button. That one menu changes both the model that answers and the effort level. For his memo, Jonah opens the menu and raises the effort level, which gives better synthesis when data from several financial platforms is combined. If the memo still falls short, he returns to the same menu and picks a more capable model. For a quick task such as simple formatting, he lowers the effort level there first, and he tries a less capable model if he still wants faster answers.